# Reading a `BetaGoogleManagedDataControls` response

In the Claude API, each user profile has one `BetaGoogleManagedDataControls` object, which records its encryption key and storage bucket settings for Claude on Google Cloud's Agent Platform. The object supports reading and updating; creating and deleting it are not possible. The beta Update Google-Managed Data Controls endpoint returns this object.

A typical update enables the customer-managed encryption key control, `cmek`, with a key for the US region. It is a POST to `https://api.anthropic.com/v1/user_profiles/$USER_PROFILE_ID/providers/google/data_controls` with this body:

```json
{"cmek": {"type": "enabled", "external_key_ids": {"us": "ekey_01SDCCSbTxrXDpWc1phhtcfK"}}}
```

The sample 200 response below illustrates the object's shape. Both of its controls have the type `disabled`.

```json
{
  "bucket_label_value": "2f6d8c3a-91b4-4e57-8a0c-d5e1f7b3a924",
  "cmek": {
    "retired_keys": [
      {
        "expires_at": "2026-09-29T09:14:03Z",
        "external_key_id": "ekey_01SDCCSbTxrXDpWc1phhtcfK",
        "region": "us"
      }
    ],
    "type": "disabled"
  },
  "storage": {
    "retired_buckets": [],
    "type": "disabled"
  },
  "type": "google_managed_data_controls",
  "updated_at": "2026-08-30T09:14:03Z",
  "user_profile_id": "uprof_011CZkZCu8hGbp5mYRQgUmz9"
}
```

At the top level, `type` is `"google_managed_data_controls"`. Beside it are `user_profile_id`, `updated_at`, `bucket_label_value` and one entry for each control.

The `cmek` entry has a `type` of its own and a `retired_keys` list. The single item in this sample's list gives an `external_key_id`, a `region` and an `expires_at` timestamp.

The `storage` entry describes the customer-owned storage control. It pairs a `type` with a `retired_buckets` list, which is empty in this sample.